According to the `infringement-triage` skill in the ip-legal plugin of Anthropic's claude-for-legal repository, the infringement factors are symmetric whether the user is the potentially senior party, whose IP is being taken, or the potentially accused party, who is being looked at. What differs is the output. A "mine's being copied" triage routes toward an assertion letter, and a "we might be exposed" triage routes toward a risk memo.